**Just finished adding Salesforce to Claude Tag. What's a quick way to prove that it works and that it's running as the right account?**

Run a two-part check. First, go to a channel where the Salesforce connector is on, start a new thread, and send a request like this one:

```text
@Claude list the five most recently modified Opportunities in Salesforce.
```

Second, open Salesforce Setup and look at the login history of the integration user, the dedicated user you set as the run-as user of the connected app. Seeing the call there confirms that it landed under that user. Both conditions in the first step matter for the test: the connector has to be on in that channel, and the thread should be a new one.